# How to start a `/math-proof:siege` run and what it returns

The siege skill belongs to the math-proof plugin for Claude Code, kept in Anthropic's claude-plugins-official GitHub repository. It works on a single hard mathematics problem in rounds. In each round a judge writes a few self-contained questions, independent workers answer them, and the judge maintains a ledger of what is proved, refuted and open. The rounds continue until the judge concludes or they run out.

**1. Allow for the time.** A run takes hours and dozens of worker runs.

**2. Invoke the skill.** The usage line is:

```
/math-proof:siege [NAME=value settings] <the problem, stated in full, or the path of a file holding it>
```

Optional settings come first. The skill's argument hint also accepts `DIR=run-directory`, which names the directory for the run's files, called DIR below.

**3. Watch for a raised goal.** The goal is the statement the run is trying to settle, and the judge may raise it to a more significant statement once it is proved. When that happens, the Claude session orchestrating the run is instructed to tell you and to copy the proved result to `DIR/result-so-far.md`.

**4. Read proof.md.** When the rounds are over, the judge writes a self-contained `proof.md`, a worker checks it, and the judge finalizes it. Its Status section says plainly what is and is not proved. The ending is longer unless the goal the run finishes on was both proved and checked twice during the rounds: in every other case, extra revision passes and a last wave of full proof attempts come before finalizing.